A board-game publisher has two Claude projects: a rules-checking helper for its designers, and a rules chatbot for players that launches next season. The lead developer needs to know how to split their traffic, and by when.

Enterprise Frontier Safeguards (EFS), in beta on Claude Platform, answers by use type, through requirements that the Verification Portal can ask the company to confirm before it accepts the terms. For **Internal use**, where only the company's team uses Claude, traffic is separated with workspaces within 2 weeks. For **Customer use**, where people outside the business use the product, traffic is separated with user profiles before customers are served. The designers' helper follows the first rule and the player chatbot the second, so user profiles must be ready ahead of launch. Offering EFS to customers also needs Anthropic's approval.